**Post-mortem: an effort comparison on the Claude API that had to be discarded**

This illustrative review covers a first attempt to compare the `medium` and `high` levels of `output_config.effort`, the Claude API setting that scales thinking and tool-call depth. The run reported `medium` as one task better and a few cents more expensive. Four problems made that result unusable.

**Effort was switched inside one session.** The script changed top-level effort partway through a conversation. Doing so invalidates the prompt cache, so the requests after the switch lost their cached prefix and the cost comparison was distorted. Each level needs a session of its own.

**The requests differed in more than effort.** A timestamp in the system prompt changed between runs. Cells in a sweep must match byte for byte apart from `output_config.effort`, and the model must stay fixed from start to finish.

**The order was shuffled.** Requests from both settings were interleaved at random, which left cache reads incomparable. The corrected plan finishes the whole sample at one setting, then starts the next setting, using the same stable order each time. Should the cache meters still show a material difference between settings, the write-up will say so and lean on output-side cost.

**A single run was over-read.** A gap of one or two tasks in pass rate, or of cents in mean cost, falls within noise when each setting has run once. The remedy is repeat trials at the settings still in contention, proposed together with what those trials will cost.

The team reran both levels under these rules before drawing a conclusion.